Mei runs nightly Claude Code jobs through Vertex. One morning she found a job frozen for hours because a response had stopped arriving partway and nothing ever gave up on it. She wrapped the job in a home-made kill timer.

Claude Code 2.1.169 (June 8, 2026) restored a default idle timeout of 5 minutes on Vertex and Foundry. With it, a stalled stream, meaning a response that has gone quiet mid-delivery, aborts instead of hanging indefinitely. The timeout is the default on those two providers, so updating was all Mei needed to get it.

A colleague who would rather keep waiting on a silent stream can opt out:

```
API_FORCE_IDLE_TIMEOUT=0
```

Opting out removes that 5-minute abort, which is the protection against a stalled stream hanging with no end.